**Q: We already have SCIM groups set up. I can filter Claude Enterprise analytics by those, right?**

Yes. Admins on Claude Enterprise can filter the analytics dashboard by their SCIM groups. The filter applies to the dashboard that reports usage and cost by group and user, where output such as artifacts created, files edited, and skills and connectors used appears next to what it cost. Anthropic announced SCIM group filtering as part of a set of new analytics and cost controls for Claude Enterprise, which also includes Claude Code value and usage tabs, plain-language questions, and spend alerts.